Daniel, a claims reviewer, disagrees with a recommendation from the AI agent his team started using last week. He hesitates to change it, worried that doing so will look like a complaint about the new system.

Anthropic's forward deployed engineering (FDE) agent playbook addresses this through training during rollout. The people who will work with an agent need to know four things: what it does, what it does not do, how to escalate, and how to override it. They also need to know that overriding the agent is expected and is not a sign that something has gone wrong.

A team following the playbook would have told Daniel this in training, along with the override procedure itself. He could then change the recommendation as a normal part of his job, and he would know how to escalate a case when needed.